**We want to save resumption tokens from the beta Claude Messages API in a short fixed-width database column and replay them next week. Any problem with that?**

Both parts of the plan fail. A token from `stop_details.resumption` with `type: "available"` has to be sent back unchanged within 24 hours, so a week is too long. It can also be far larger than the rest of the response, and its size and encoding can change, so a short column risks cutting it. Store it whole as an opaque value.

To continue the stopped turn, send the request again with the response's content at the end of `messages` in an `assistant` message, and add:

```json
{"resumption": {"type": "enabled", "token": "..."}}
```

Put the stored token in place of the dots.